# How Notion Arrived at Claude Managed Agents: The Steps

Anthropic's case study of Notion, the collaborative AI workspace, describes these stages on the way to native agents.

**1. Knowledge was hard to find.** Process guides, product specs, project docs and meeting notes accumulated in Notion, and making all of it findable was the first challenge.

**2. Notion compared models.** For its AI features, co-founder Simon Last's team tested multiple providers. Claude Opus came out consistently ahead on the three criteria that mattered most: reasoning, instruction-following and tone. Last said that for one-click skills, certain tasks like writing and editing "were better served by Anthropic's models," and concluded, "Ultimately, we found Claude to be the best across the board."

**3. Agents exposed a collaboration gap.** As agents became able to do real work, most use stayed one-to-one, with one person, one agent and one machine. That arrangement offered no approval workflows, no view of agent output and no way for teammates to join and iterate.

**4. Customers built workarounds.** A demo of agents working on a kanban board went viral, and customers then rigged together webhooks and custom servers to get Claude running inside Notion. Product Manager Eric Liu said they were "willing to jump through hoops to have a native experience of agents within Notion," adding that "Claude was the one people wanted most."

**5. Notion made the experience native.** It integrated Claude Managed Agents, Anthropic's APIs for building and deploying cloud-hosted agents, which Liu said "can handle long-running sessions, manage memory, and deliver high-quality outputs over time." By his account, users can now delegate open-ended, complex tasks, from coding to generating slides and spreadsheets, without leaving Notion.